**Shapes: Live HR Data Inside Claude**

Shapes is a plugin listed in the Claude Marketplace under the line "Analyse your live people data, right in Claude." People data here means an organization's HR (human resources) data. The piece that makes the connection is called Shapes MCP, and it links Claude directly to that live HR data so that users can analyse it within a conversation.

The marketplace listing names four subjects that a user can ask about: headcount, attrition risk, compensation gaps (shortened in the listing to "comp gaps") and time off. It adds "and more," so these four are examples and do not mark the limit of what can be asked. The answers, the listing claims, are instant, and the user gets them without switching tools.

Access follows the rules already set in Shapes. According to the listing, a user's existing Shapes permissions carry through to every conversation with Claude, "so everyone only sees what they're already allowed to." On that description, what a person can view through Claude is determined by what that same person is permitted to view in Shapes.

Setup is covered in one sentence of the listing: "Connect in minutes, no engineering required." That sentence makes two separate claims, one about how long the connection takes and one about the kind of work it needs. The listing page carries an "Add to Claude" link.